Lukas is a graduate student with a folder of interview transcripts on his laptop and a test database running on localhost. So far he has exported query results and pasted them into Claude one batch at a time.

Both resources run on his own computer, so the fitting feature is a desktop extension: a connection that runs locally and links Claude to tools on the machine. It suits local files and folders, a database on localhost, and desktop applications. To install one, Lukas opens Claude Desktop and goes to Settings → Desktop app → "Manage" next to Extensions. In the older Settings layout, the path is Settings → Extensions.

The trade-off is reach. A desktop extension is available only in Claude Desktop and Claude Code, so Lukas cannot use it from Claude on the web or on mobile.